How much may be spent, and which measured change to a Claude application should be kept, are the user's choices. An agent following the claude-api skill's latency workflow offers them as concrete options, recommendation first, and batches pending decisions into one call of the `AskUserQuestion` tool. That tool can be missing, as in headless runs. The fallback is short questions asked singly, or, if the user said not to wait, a stated assumption before carrying on.